**Internal URL format: `scheme://host:port`**

The internal URL is the value of a route in a Claude Enterprise MCP tunnel's proxy config, and it gives the address of a server that the tunnel routes to. It takes the form `scheme://host:port`, and nothing follows the port, because a path is not allowed. The host can be a name or an IP address:

```yaml
routes:
  docs: http://docs-mcp.example.corp:8080
  search: http://10.0.12.7:9000
```

An `https://` URL has one more requirement: the proxy settings need either `include_system_cas` or a mounted `ca_file`.